**Worked Example: From One Timed Build to One Log Line**

Suppose a team runs the feasibility prompt of the Claude Code Migration Kit, `prompts/00-feasibility.md` in anthropics/code-migration-kit-with-claude-code, on a repository whose build and typecheck are separate commands.

Under the prompt's rules Claude may run the build once and the typecheck as well, and may gather counts with read-only commands like grep, git log and line counts. It may not run the tests or edit the code. The timings become the baseline for the call on what verification costs, and the report must state the scaling assumption it uses to estimate that cost for the target language. A neighboring call decides whether the architecture maps one-to-one onto the idiomatic target language or needs restructuring.

For "Cost & duration," the report lays out its drivers:

```
file count × review topology × referee price
```

Review topology here means an implementer, two reviewers and a fixer per unit. The result is reported as a banded, order-of-magnitude token estimate, since the prompt forbids a precise number as likely to be wrong and to erode trust. Wall-clock and active-attention minutes are then estimated per step.

The last action is the only write allowed: one timestamped line appended to `migration/cost-log.tsv`. If the file doesn't exist, it is created with the tab-separated columns `step`, `timestamp`, `wall_clock_min`, `tokens`, `subagents` and `model`. The prompt's sample of a valid row is:

```
3	2026-06-11T14:02Z	21	2035336	35	claude-sonnet-4-6
```

That row records step 3, 21 wall-clock minutes, 2035336 tokens, 35 subagents and the model `claude-sonnet-4-6`. The step number and values vary from run to run, while the format stays fixed. No `key=` prefixes are used, and a value that isn't available is written as `unknown`.